An admin at a small publishing company has created a Google Cloud project, turned on billing, and been asked to make it ready for Claude. She prefers the terminal and wants to know what to switch on first.

For Claude on Google Cloud (Google managed), the first step is turning on the Agent Platform API. Agent Platform, formerly Vertex AI, is the part of Google Cloud where Google operates the Claude models, and its service name is `aiplatform.googleapis.com`. She points the gcloud CLI, Google Cloud's command-line tool, at the project and then enables the service:

```bash
gcloud config set project YOUR-PROJECT-ID
gcloud services enable aiplatform.googleapis.com
```

She replaces `YOUR-PROJECT-ID` with the project's ID. This is done once per project. The project isn't ready yet, though: a Claude model must also be enabled in Model Garden, the console area where each model has a card.